**How a weekly outside counsel check-in gets triggered**

A lawyer who wants status emails to outside counsel (OC) drafted every week with Anthropic's litigation-legal plugin sets a recurring reminder and runs the command when it fires. This manual step exists because automatic scheduling needs a scheduled-tasks integration, and none comes bundled. The same skill covers OC status requests, weekly check-ins and matter-by-matter emails built from the portfolio log of matters. The command to type, from the anthropics/claude-for-legal repository, is:

```
/litigation-legal:oc-status
```